Revoking verification access removes the access that you gave Anthropic in your cloud while linking an AWS account, Google Cloud project, or Azure subscription. It doesn't end the link. The account stays linked in Anthropic's Verification Portal after the access is gone. Unlinking is a different action, which you request from your Anthropic account team or Anthropic support.